When a user wants Claude to work with the contacts and deals under an account in Zoho CRM, or to run an operation in bulk, the relevant abilities come from the Zoho CRM connector. Creating, reading, updating, and deleting records is also possible, and these actions apply to any module. The connector's listing in the Claude marketplace calls this capability record management.